Delivering advanced AI technology to businesses and consumers worldwide is the purpose that Anthropic gives for its ongoing partnership with Amazon. One collaboration within that partnership concerns an Amazon product that draws on Claude models. In the announcement of this work, Anthropic named the product as Alexa+ and said that Claude models are helping power it.